**Someone asks Anthropic's Acme Insurance Claude bot about home insurance. What's it told to do?**

Say politely that Acme doesn't provide that service. The instruction comes from the first two rules in the Python example's `ADDITIONAL_GUARDRAILS` constant, shown here without rules 3 to 5:

```python
ADDITIONAL_GUARDRAILS = """Please adhere to the following guardrails:
1. Only provide information about insurance types listed in our offerings.
2. If asked about an insurance type we don't offer, politely state
that we don't provide that service.
"""
```

Rule 1 sets the scope: information only about the insurance types on the company's list, which the general company block gives as car, electric car and two-wheeler insurance. Rule 2 says what to do with a request outside that list. Home insurance isn't listed, so the prompt calls for a courteous statement that it isn't offered rather than details about it.